# Worked example: what applies in a Claude Tag channel

The `anthropic_beta_claude_tag_slack_channel` data source in the Anthropic Terraform provider (public beta) reads a Slack channel set up for Claude Tag, returning either its stored settings or, with `include_inherited`, the settings that apply in it. Consider a channel with one broader settings level above it.

- The broader level sets instructions and an `environment_id` that starts with `env_`.
- The channel sets its own instructions and an `environment_id` that starts with `ccpool_`.
- No level sets `model`, and the channel stores no reply mode.

```hcl
data "anthropic_beta_claude_tag_slack_channel" "example" {
  find_one_by = {
    slack_workspace_id = "T0123ABCD"
    slack_channel_id   = "C0456EFGH"
  }
  include_inherited = true
}
```

**Instructions.** Both texts count. Instructions add up across levels and are joined broadest first, so the broader level's text comes before the channel's.

**Environment.** An `env_` value names the environment that Claude's sessions run in, and a `ccpool_` value names a self-hosted runner pool. The nearest level that sets the field decides, so the channel's runner pool applies.

**Model.** The field would hold a model identifier or the name of a model line from the nearest level that sets one. Since none does, Claude uses the product's default model.

**Reply mode.** With none stored on the channel, Claude follows the reply mode chosen in Slack if one was chosen, and `automatic` otherwise. If a mode is stored on the channel later, it can be changed but never cleared.